**Tapping through an app alone, beside the conversation**

Beatriz, a product manager, wants to try the new checkout screens herself next to her Claude conversation, with only her own taps on the simulated phone.

In Claude Code Desktop's iOS Simulator pane, she clicks **Attach simulator**. On the permission screen, if she sees **Always allow**, she clicks **Cancel** beside it. If she sees **Continue**, she clicks it, then clicks **Cancel** in the dialog that follows. The device attaches and responds to her taps, and Claude's access stays off at least until she restarts the desktop app. After a restart, Claude might use the device without asking in Bypass permissions mode.

The pane is a macOS public beta on Pro, Max, Ultra, Team, and Enterprise plans, unavailable in HIPAA-configured Enterprise organizations or through a third-party provider.